# Memo to workshop helpers: setting up laptops for the Claude API session

Attendees choose their own language, so each helper should know how a project gets its Anthropic SDK and how the finished program is started.

| Language | Install the Anthropic SDK | Code file | Run |
|---|---|---|---|
| Python | `pip install anthropic` | `quickstart.py` | `python quickstart.py` |
| TypeScript | `npm install @anthropic-ai/sdk` | `quickstart.ts` | `npx tsx quickstart.ts` |
| C# | `dotnet add package Anthropic` | `Program.cs` | `dotnet run` |
| Go | `go get github.com/anthropics/anthropic-sdk-go/v2` | `main.go` | `go run .` |

TypeScript attendees have two commands to run ahead of the install: `npm init -y`, then `npm pkg set type=module`. Their file opens with `import Anthropic from "@anthropic-ai/sdk"`, and the `await client.messages.create(...)` call sits at the top level with no wrapping function.

Java attendees need a check before anything else. Confirm that the JDK is version 25 or later and that either Gradle or Maven is on the `PATH`. One of the two is enough. The Java SDK arrives through a build file, `build.gradle.kts` for Gradle users or `pom.xml` for Maven users, which is added after the folders exist:

```bash
mkdir -p claude-quickstart/src/main/java && cd claude-quickstart
```

The Java code is saved as `QuickStart.java` in the Java source directory, usually `src/main/java/`. For anyone on Gradle, look for this block in `build.gradle.kts`, since it names the class that holds the program:

```kotlin
application {
    mainClass = "QuickStart"
}
```

Gradle users then start the program with `gradle run`.